Ten models support adaptive thinking (Claude deciding whether and how long to reason) in the Messages API on both Bedrock options: Claude Fable 5.1 and 5, Claude Mythos 5.1, Claude Opus 5.5, 5, 4.8, and 4.7, Claude Sonnet 5.5 and 5, and Claude Haiku 5.5. Of the two options, only Amazon Bedrock lists Claude Mythos 5. Claude Sonnet 4.6, Sonnet 5.6, Opus 4.6, Opus 5.6, Mythos 5.2, and Fable 5.2 are listed only by Amazon Bedrock (bedrock-runtime).